A platform engineer sets `desktopHome` to `off` in the company's MDM profile so that staff have only Code in Claude Desktop on a third-party platform (3P). The profile is deployed, but the **Claude** tab is still there. The company also serves configuration from a bootstrap server, and its response doesn't mention the key.

That combination explains the symptom. Once Claude Desktop gets a bootstrap response, it ignores `desktopHome` in the MDM profile, even if the response leaves the key out. Current versions read an unset `desktopHome` as `standard`, the value that turns on Unified Claude, the single tab for chats and tasks.

The fix is to put the key in the bootstrap response itself:

```json
{
  "desktopHome": "off"
}
```